**Color guidelines in the agent-development skill**

The color guidelines in the plugin-dev agent-development skill match each value of a Claude Code plugin agent's `color` field, its visual identifier in the UI, to a type of work. `blue` and `cyan` are for analysis and review. `green` is for success-oriented tasks. `yellow` signals caution and validation. `red` is for critical and security work, and `magenta` is for creative and generation tasks.